Testing a Claude Managed Agents (beta) scheduled deployment does not require waiting for its cron expression to match. A developer can start a session right away, and the resulting deployment run is distinguishable in the history because its `trigger_context.type` is `"manual"`, where scheduled runs show `"schedule"`. The way to do it is the deployment's `run` endpoint, called in Python like this:

```python
run = client.beta.deployments.run(deployment.id)
```